A session, as Claude Managed Agents (beta) defines it, is a running instance of an agent within an environment. It performs a specific task and generates outputs. The agent supplies the model, system prompt, tools, MCP servers and skills, while the environment says where the run happens: an Anthropic-managed cloud sandbox or a self-hosted one. Sessions are stateful, and their transcripts persist until you delete them.